**I thought setting `CLAUDE_CODE_USE_BEDROCK` beats every other credential in Claude Code. Is that always true?**

Not always. Cloud provider credentials do hold first place in Claude Code's authentication precedence, the order it follows when several credentials are present. They apply when you set `CLAUDE_CODE_USE_BEDROCK`, `CLAUDE_CODE_USE_VERTEX`, or `CLAUDE_CODE_USE_FOUNDRY`, and they outrank `ANTHROPIC_AUTH_TOKEN`, `ANTHROPIC_API_KEY`, and a subscription login.

A Claude apps gateway, the self-hosted gateway an organization can run for corporate SSO sign-in, is the exception. For as long as you're signed in to one, model requests carry the gateway token and bypass the whole precedence list, even when one of those three cloud provider variables is set.